**Decision guide: where does a rule belong in a commerce agent?**

The commerce-architecture skill of the commerce-builder plugin for Claude Code sorts an agent's rules by how often they apply. Its guidance describes the reference shopping and merchant agents in anthropics/commerce-agents.

*Does the rule matter while one call's arguments are being filled in?* Write it in that tool's description, which `build_tools` produces in each role's `tools/registry.py`.

*Does it apply on most turns?* Put it in the static prompt, built by `build_static_system` in each role's `prompt.py`. Cart and checkout, the staged-write contract, presentation grammar, tool order and trust rules all live here.

*Is it a multi-step procedure that a minority of requests need?* Make it a skill, loaded on demand from `shopping-agent/skills/` or `merchant-agent/skills/`. If the core journey needs the rule on most conversations, it moves a layer down.

*Is it an eligibility, pricing, inventory or quantity rule?* Enforce it in the backend, the class through which the agent reaches the deployment's systems. The gates have a different job: they check provenance and caps.

When the answer is a skill, create a directory holding `SKILL.md`. The file opens with frontmatter fields `name` and `description`, followed by the body, and `parse_skill_md` in `commerce_common/skills.py` parses it. The description should name the class of request and include no sample utterances.

Only the index of skills goes into the static prompt. `SkillRegistry.index_block` produces it, sorted by name, and the `load_skill` tool returns one body at a time. The Agent SDK path links the same directories into `.claude/skills/` with `ensure_project_skills`, and `SKILL_TOOL_ADAPTER` points the model at the SDK's `Skill` tool. Hosted manifests list the directories under `skills[]` in `agent.yaml`.